A regulatory reporting specialist prepares a fund manager's submissions to regulators. Before each deadline he gathers figures from across the firm and checks what has changed since the last submission.

Anthropic's guide "The AI investment firm" describes agents supporting both steps. For regulatory filings, agents assemble the data and draft a comparison with the prior filing. That work is done for the preparer, which is the specialist's role here.

The guide's examples of such filings span two regions. In the US, it names Form PF and Form ADV. In the UK and EU, it names Annex IV reports under the AIFMD (Alternative Investment Fund Managers Directive). This support sits in the same use case as treasury work, in which Claude tracks margin and cash.